The code execution tool is only one of three types that a C# developer works with for programmatic tool calling on the Claude API. In the Anthropic C# SDK that tool is `CodeExecutionTool20260120`, and the feature runs on the non-beta `client.Messages.*` endpoint. Two block parameter types, neither carrying a `Beta` prefix, complete the set: `ContentBlockParam` and `ToolResultBlockParam`.

```csharp
// Programmatic tool calling (non-beta, client.Messages.*):
//   CodeExecutionTool20260120
//   ContentBlockParam
//   ToolResultBlockParam
```